`deny` and `mask` are the modes for entries in Claude Code's `sandbox.credentials`, the setting that protects credential files and environment variables from sandboxed commands. `deny` hides a file's contents, or removes a variable from the environment Claude Code starts sandboxed commands with. `mask` replaces the value with a placeholder, and the sandbox proxy substitutes the real value on outbound requests. Claude Code honors `mask` entries only from user settings, managed settings, and the `--settings` flag.